**Q: How do I let Claude work on a particular website from Claude Code? And does auto mode still go through the per-site check?**

To let Claude act on a site through the Claude in Chrome extension, approve the site when Claude Code asks you.

Auto mode, the Claude Code permission mode in which a classifier can approve calls, changes this in one case. When the classifier itself approves a browser call to a site, the extension can skip its own per-site check for that call. That shortcut doesn't apply if your permission rules deny any site to Claude in Chrome. The condition is "any site", so a deny rule for one site removes the skip for calls to other sites as well.